Five new hires start on Monday at the marketing agency where Lucia handles office operations. The agency has a Claude Team plan, Lucia is its admin, and she needs the newcomers set up.

Self-serve seat management lets her do this herself. It is one of the admin controls that Anthropic announced for Claude business plans on August 20, 2025, and both the Team and Enterprise plans include it. Through the admin panel, admins can purchase new seats, directly manage seat allocation and provision users. Lucia opens the admin panel, buys the seats that the agency lacks, allocates them to the five new hires and provisions them as users.